`plant_setup.py find` names the two files that Claude writes in Step 11 of the Claude for Manufacturing `onboarding` skill. The skill says to write those two files first and the two pages afterwards. The plant's profile goes to `profile_path` and records each commercial rate by its state only, while the actual rate values go to `rates_path`. Neither is ever written to the export folder. When no location is writable, the instruction to Claude is to say so, print both, and stop.